**Q: Designing a document Q&A service on the Claude API. Can Claude trigger the lookups itself, or must the documents be fetched some other way?**

Both designs count as retrieval augmented generation (RAG), the technique of retrieving relevant information from an external knowledge base at runtime and passing it into the model's context window with the query. In RAG, the model itself does not necessarily retrieve the data, so the fetching can happen without its involvement. The model can do the retrieving, though, through tool use with a retrieval function. If you want Claude to trigger lookups in your service, tool use combined with a retrieval function is the mechanism that makes it possible.